Mei, a business development rep, has a first conversation tomorrow with a company she knows only by name. She needs background, and she wonders whether a colleague has already entered this company in the team's records. The `account-research` skill in Anthropic's knowledge-work-plugins sales plugin handles both. A plain request starts it, as in the README's example:

```
Research Acme Corp before my call tomorrow
```

The skill gives her a company overview, recent news, likely priorities and fit against her ICP, the ideal customer profile that describes who her team sells to best. It also checks whether the company is already in her CRM, the system holding customer records. When tools are connected, account research uses data enrichment and the CRM. With nothing connected, it relies on web search and the context she provides.